Enterprise Admin Console sign-in for Claude Desktop 3P depends on a set of hosts that the device must reach, in addition to those on the Firewall rules list. Any user sign-in needs `claude.ai`, `assets-proxy.anthropic.com`, `captcha.claudeusercontent.com`, `hcaptcha.com`, `*.hcaptcha.com`, and `challenges.cloudflare.com`. A sign-in with single sign-on also needs `api.workos.com`, `auth.workos.com`, and `sso.claude.com`.